Three to five brand colors, used consistently from start to finish, make up the palette recommended for charts in an equity research initiation report built on Anthropic's template. Fonts should be professional, with Arial and Calibri named as examples. No chart should lack clear labels and a legend, and a citation of its data source goes at its foot. These rules are the chart style guidelines of `report-template.md`, the initiating-coverage skill's template in the anthropics/financial-services GitHub repository.